A litigation associate has a rough table matching patent claims to a rival's product, produced during an early look at the dispute. A partner asks whether it can be turned straight into formal contentions.

It is not built for that. The claim chart from the infringement-triage skill, in the ip-legal plugin of Anthropic's claude-for-legal repository, is a first pass meant to identify the strongest and weakest mappings. For a detailed element-by-element chart suitable for infringement or invalidity contentions, the skill directs users to run:

```
/litigation-legal:claim-chart
```

That litigation claim chart builds the full chart with pin cites, claim construction flags, dependent claims and the verification workflow that contentions require. The triage chart, by comparison, maps each independent claim. The associate can use it to see where the case looks strong or thin, then run the handoff command.